# A walkthrough of two ways to break a resumed Claude Haiku 5.5 chat

Consider a tutoring service built on the Messages API. It saves each chat with Claude Haiku 5.5, including the thinking blocks (content blocks of type `thinking` that carry the model's reasoning), and resumes the chat the next day. Two schools use the service, each through its own unlinked account, and all chats live in one database.

**Mistake one: the wrong account.** A background worker loads a chat that the first school's account produced and sends it through the second school's account. Claude Haiku 5.5 thinking blocks function only in their originating account or one linked to it. The API therefore discards them before they reach the model. The request still completes, so the service sees a normal response that was written without the earlier reasoning. The remedy is to note which account produced each chat and to replay the chat through that same account.

**Mistake two: a refreshed prefix.** On resuming, the service rewrites the `system` prompt with today's date and removes one entry from `tools`. Each stored thinking block depends on everything that came before it staying identical: the `system` prompt, the `tools`, and each earlier message. The edits make the blocks fail the prefix check, the test of whether that preceding content is unchanged.

A failed prefix check doesn't have one guaranteed result. It may come back as a 400 error, or it may not, and the service needs handling for both outcomes. The remedy is to treat the chat as append-only: new turns go on the end, and whatever was already sent is left as it was.